**I need to run my own code when a user enters or leaves a Zoom Video SDK UI Toolkit session. I'm guessing I can add listeners but there's no way to remove them?**

You can do both. The Zoom Video SDK UI Toolkit exposes two session events, each through a method that takes a callback: `uitoolkit.onSessionJoined()` and `uitoolkit.onSessionClosed()`. Each has a matching method for unsubscribing, `uitoolkit.offSessionJoined(callback)` and `uitoolkit.offSessionClosed(callback)`.

```javascript
// Session events
uitoolkit.onSessionJoined(() => {
  console.log("Session joined");
});

uitoolkit.onSessionClosed(() => {
  console.log("Session closed");
});

// Unsubscribe
uitoolkit.offSessionJoined(callback);
uitoolkit.offSessionClosed(callback);
```